The builder of a fitness-coaching backend has two settings to serve. His deployed C# service receives its configuration from the environment, while a quick experiment on his laptop is easier when he can hand the key over directly in code.

`AnthropicClient`, the client class of the Anthropic C# SDK for the Claude API, accepts both styles. Created with no arguments, it is configured from the `ANTHROPIC_API_KEY`, `ANTHROPIC_AUTH_TOKEN` and `ANTHROPIC_BASE_URL` environment variables:

```csharp
using Anthropic;

AnthropicClient client = new();
```

For manual configuration, he sets properties when constructing it:

```csharp
using Anthropic;

AnthropicClient client = new() { ApiKey = "my-anthropic-api-key" };
```

A combination of the two approaches also works, with some values set as properties and others coming from environment variables. The coaching service can therefore use the first form in deployment and the second for the experiment.